**Sending a version, beta values or a workspace ID with a file metadata request**

When fetching a file's metadata from the Claude API, a caller can attach a version string, a list of beta values, or a workspace ID string as request headers. The version goes in `anthropic-version`, the array of `AnthropicBeta` values goes in `anthropic-beta`, and the workspace ID goes in `anthropic-workspace-id`. All three are optional headers of the beta Get File Metadata endpoint, which is reached at `GET /v1/files/{file_id}`.